Starting a Zoom meeting as host through the Meeting SDK can call for an extra credential. When the platform or SDK flow requires it, the host needs a Zoom Access Key, abbreviated ZAK. Hosting also carries its own role number, `role=1`, while an attendee who joins uses `role=0`. The Zoom plugin for Claude covers both points in step three of its Meeting SDK triage intake, headed "Join vs Start, and Role".